**Reading `/reload-plugins` output in Claude Code**

`/reload-plugins` prints output that tells you whether a plugin hook's `Plugin directory does not exist` failure is resolved in Claude Code:

- `Reloaded:` with no errors line: the hooks no longer point at the missing directory.
- `N errors during load. Run /plugin for details.`: open the **Errors** tab in `/plugin` and act on the message it shows.
- A line ending `Run /reload-plugins --force to apply.`: nothing reloaded and the hooks keep failing, so run `/reload-plugins --force` at the Claude Code prompt.